Ravi has two jobs for Claude Code today. One is a crash that he must track down with a teammate watching, an hour before release. The other is a nightly pipeline that tidies code while everyone sleeps. He wonders whether both deserve the quicker, pricier setting.

Only the first does. Fast mode, toggled with `/fast`, makes supported models such as Opus 5.5 up to 2.5x faster at a higher cost per token. It suits interactive work where response latency matters more than cost: rapid iteration on code changes, live debugging sessions and time-sensitive work with tight deadlines.

Standard mode is the better choice for long autonomous tasks where speed matters less, for batch processing or CI/CD pipelines, and for cost-sensitive workloads. Ravi turns fast mode on at the start of the debugging session and leaves the nightly pipeline at standard speed.